`disableAutoMode` is a Claude Code settings key that turns off auto mode, the permission mode in which a classifier decides what gets blocked and allowed. The key has two effects. It removes auto mode from the `Shift+Tab` cycle, and it changes how sessions begin: any session that would have started in auto mode starts in `default` mode instead. This applies whether auto mode was requested with `--permission-mode auto`, chosen in a settings file, or supplied by the built-in default.

```json
{
  "disableAutoMode": "disable"
}
```